A museum cataloging tool turns curators' handwritten-then-typed notes into records with artist, year and medium. The developer is comparing Claude Fable and Claude Mythos versions on the task and wants every run to return the same record shape, so results line up in a spreadsheet.

Structured outputs on Claude Platform provide that shape by making Claude's response follow a JSON schema sent with the request. The supported Fable models are `claude-fable-5-2`, `claude-fable-5-1` and `claude-fable-5`. On the Mythos side, support covers `claude-mythos-5-2`, `claude-mythos-5-1`, `claude-mythos-5` and `claude-mythos-preview`.

In the Python SDK, the developer writes one Pydantic class for the catalog record, passes it as `output_format` to `client.messages.parse`, and changes the `model` argument among those seven IDs for each comparison. Each run's result is read from `response.parsed_output`.